After reading a sample explanation of interval funds during setup, a client service associate wants to open the original conversation and look through the material behind it. Where should he go?

The answer is the session link. In the onboarding example for CAISey, CAIS's assistant, Anthropic's Claude for Financial Advisors plugin tells Claude to show the answer, list the citations under it, and then give the session link. The address is to be given whole, and it is presented as the place where the advisor can read the thread in CAIS with its sources. The rule follows "Reading an answer" in the plugin's `ask-caisey.md`, which covers carrying what an answer cites and its session link. He should look for the full address after the citations.